Claude Code works in codebases of any size, including a monorepo with many packages or a single repository with millions of lines. Its defaults, however, are tuned for smaller projects. As the codebase grows, those defaults can fill the context window with instructions and file reads that have nothing to do with the current task. The result is extra token cost and degraded performance from Claude. The remedy is to scope Claude to the part of the codebase that a task actually touches.